`BetaManagedAgentsCronScheduleParams` and `BetaManagedAgentsCronSchedule` are the two cron schedule objects for Managed Agents in the Claude API's beta Deployments API. Both describe a 5-field POSIX cron schedule. `BetaManagedAgentsCronScheduleParams` uses literal wall-clock matching in the configured timezone. `BetaManagedAgentsCronSchedule` is the version that includes computed runtime timestamps alongside the schedule.